**Our internal skills and plugin marketplaces have names that hint at projects. Does Anthropic see those names from Claude Desktop on 3P?**

Some of them, through Claude Code's usage telemetry, which is part of non-essential telemetry. In Claude Desktop on third-party (3P), Claude Code sends the names of skills, slash commands, and plugins. Marketplace names depend on where the marketplace comes from:

- Listed in the device's Claude Code managed settings: the name is sent.
- Added by the user, or listed in a project's Claude Code settings: the name is sent in Code sessions.
- Plugins from `allowedPluginMarketplaces` or the `org-plugins/` directory: Claude Code sends the word `inline` in place of a marketplace name.

Setting `disableNonessentialTelemetry` to `true` turns the category off.